**Q: My app on Claude Managed Agents needs a cancel button. If I send a message saying "stop", won't it just sit behind whatever else the user already queued?**

A plain message would be processed in order with the other queued user events. Send a `user.interrupt` event instead. It jumps the queue, going ahead of any pending user messages, and forces the session into `idle`. Map your "stop", "nevermind" and "cancel" commands to this event, sent through `POST /v1/sessions/{id}/events`.

The exception to know is a session paused at its budget. There the interrupt is accepted and ignored, so nothing changes.